**Anatomy of the gap-surfacer status report**

Mode 2 of the gap-surfacer skill, part of the regulatory-legal plugin in Anthropic's claude-for-legal repository, is a status report on open policy gaps, meaning regulatory requirements that company policy does not yet fully cover.

Under a work-product header and a dated title, the report starts with a bottom line: how many gaps need action, by what date, and which three rank highest. Six groups follow in order: 🔴 Overdue, 🟠 Due in <30 days, 🟡 Open, 👀 Watch items, In progress, and Recently closed, which lists the last 5 with their resolutions. Three summary lines then give the oldest open gap, a breakdown of gaps by owner, and the count of owner notifications sent.

The Watch items group holds entries typed `watch` or `comment-decision`. These concern rules that are not yet final, such as an advance notice of proposed rulemaking (ANPR), a notice of proposed rulemaking (NPRM) or a request for information (RFI). They are not compliance gaps, and separating them leaves the overdue and due-soon bands with real compliance deadlines only.

For each open gap, the report names `/regulatory-legal:policy-redraft` as the next step. That command yields a marked-up redraft carrying `[verify]` tags and a change summary, offered to the policy owner for review without touching the underlying policy documents.

A closing warning says that the regulation citations were AI-generated upstream and not checked against a primary source. Tags such as `[Federal Register]` or `[web search — verify]` record where each citation came from, and the skill forbids removing them when gaps are surfaced.